# Found, suspect and contained: comparing the quantities in an NCR

A nonconformance report (NCR) under the contract in the claude-for-manufacturing plugin (GitHub repository anthropics/claude-plugins-official) holds several quantities. The skill `root-cause-capa`, which consumes the NCR from `ncr-writeup`, handles uncertainty in each one differently.

| Quantity | Sign of uncertainty | What `root-cause-capa` does |
|---|---|---|
| Parts found | `qty_found` is null | It relies on `qty_found_reason` and never supplies a count of its own. |
| Parts suspect | `qty_suspect_is_minimum` is true | It prints the scope as "at least N" wherever it appears, including the 8D report and the customer pack. |
| Scope of the suspect parts | `traceability_complete` is false | It carries the widened scope forward with its reasoning and never re-narrows it. |
| Parts at a containment location | `checked: false` | It passes the entry on as unverified and never counts it as zero. |

Found and suspect can be far apart. The contract's made-up sample NCR has `qty_found: 3`, `qty_suspect: 480` and `scope_basis: lot`. Its reasoning reads:

```yaml
scope_reasoning: "All 480 parts on WO-88201 were machined from LOT-77219 on one setup with no intervening tool change, so the whole lot is suspect until sampled. The 3 found were a first-article recheck, not a full inspection."
```

The lot matters for analysis as well as scope. When an NCR arrives with no `lot_number`, `root-cause-capa` degrades, meaning that it continues in reduced form: it cannot run lot-clustering analysis, so it cannot reach a supplier-caused determination on lot evidence.